**Q: How can my Claude Code hook script tell whether it's running on the web or on my laptop? I tried checking for `CLAUDE_CODE_REMOTE=false` locally and it never matched.**

You picked the right variable but the wrong test. `$CLAUDE_CODE_REMOTE` is `"true"` in remote web environments, and in the local CLI it isn't set at all, so it never equals `false`. Test for `"true"` and treat the other case as local:

```bash
if [ "$CLAUDE_CODE_REMOTE" = "true" ]; then
  echo "remote web environment"
else
  echo "local CLI"
fi
```

Hook handlers run with Claude Code's environment, so a command hook can read the variable directly without any extra configuration.